**Oops. A teammate switched off Offline access for our Claude sign-in app while tidying settings, and every refresh now returns `invalid_client`. Have we lost all our users' refresh tokens?**

The ones that were still valid are recoverable. Turn **Offline access** back on from the app's **Permissions** tab, and those refresh tokens work again.

In signing in with Claude (a Beta Service, subject to change), `invalid_client` on a refresh isn't limited to authentication trouble. It can mean that the client assertion, which your app sends to authenticate itself, failed, or it can mean that **Offline access** is off. Your timeline points to the setting. If the error continues with the setting on, examine the client assertion next. Any token that has expired or is otherwise no longer valid returns `invalid_grant`, and that person needs to sign in again.